Dollars and tokens come from separate places when you read an organization's Claude history. For money spent in USD, send `GET /v1/organizations/analytics/cost`. For how many tokens and requests were consumed, send `GET /v1/organizations/analytics/usage`. The pair makes up Claude Platform's Usage and Cost Analytics API, which is in beta, so a curl user adds this header to every single request:

```
anthropic-beta: analytics-usage-cost-2026-08-24
```

Nothing extra is needed from an SDK or from `ant`, Anthropic's CLI, since both send that header for you.